**The scope of SEP-2567**

SEP-2567, "Sessionless MCP via Explicit State Handles" (created 2026-03-11), limits itself to the minimum needed to remove sessions from the Model Context Protocol (MCP). For that reason it leaves out any mechanism for declaring handles, the server-minted identifiers such as `basket_id` that carry state between tool calls. Marking a value as a handle through schemas or annotations is set aside as something a follow-up proposal could address.